The reg-feed-watcher source catalog, in Anthropic's claude-for-legal regulatory-legal plugin, names several regulators for which it found no RSS feed. Ireland's DPC has none, and the catalog calls it critical for GDPR enforcement. The California Privacy Protection Agency (CPPA) is noted as email list only, with no RSS located. NYDFS and Germany's BfDI are HTML only. The state attorneys general of New York, Illinois, Colorado, Connecticut, Virginia and Massachusetts publish press-release HTML pages without RSS.